Near-perfect content accuracy was common to all the leading models that one marketing platform evaluated, so accuracy did not set them apart. Placement did. When a content card had to go inside a specific sub-container instead of a generic parent element, Opus often understood the existing page structure better, according to Doug Tallmadge, CEO of Gradial. Anthropic's case study about Gradial's work with Claude Opus 4.7 calls this capability structural awareness.